# How to deploy an exact release of the Claude Managed Agents self-hosted sandboxes

These steps cover what to gather before deploying self-hosted sandboxes for Claude Managed Agents on Kubernetes with the Helm chart.

1. **Check the cluster.** The chart supports GKE, EKS and other clusters with gVisor. Its install guide lists known gaps, so read those for your cluster type.

2. **Pick a release.** Releases are named `sandboxes-vX.Y.Z`. Each one publishes the chart under the same version at:

   ```
   oci://us-docker.pkg.dev/anthropic-public-registry/sandboxes/charts/cma-sandboxes
   ```

3. **Know the two images that will run.** Both are built for `linux/amd64` and `linux/arm64` and tagged with the release's version.
   - `us-docker.pkg.dev/anthropic-public-registry/sandboxes/cma-dispatcher` is the dispatcher binary on a distroless base, with a CA bundle and nothing else.
   - `us-docker.pkg.dev/anthropic-public-registry/sandboxes/cma-sandbox` is Alpine with `bash`, `curl`, `jq`, the scripts `fetch.sh` and `worker.sh`, and the `ant` binary that `image/Dockerfile` pins and the release notes name.

4. **Pin by digest.** Someone can move a registry tag to another image, whereas a digest cannot be moved. Copy the two image digests from the release notes or from the release's `sandboxes_X.Y.Z_checksums.txt`, and set them in the chart's `image.dispatcherDigest` and `image.sandboxDigest` values. The cluster then pulls exactly the images that the release names. If your cluster admits images by policy, it can allow exactly those two digests.

5. **Set the API base URL.** The deployment works against `https://api.anthropic.com` and against a custom API base URL alike. The base URL lives in one Kubernetes Secret, and that value is the only difference between the two setups.